Wei has been hand-writing raw requests to see which functions his parking-permit server offers, and he would like one terminal command to do it before he connects the server to Claude.

The MCP Inspector, a tool for validating MCP (Model Context Protocol) servers, has a command-line mode for this. With his server running, Wei runs the following from a terminal, replacing `http://localhost:3000/mcp` with his server's own URL:

```bash
npx @modelcontextprotocol/inspector --cli http://localhost:3000/mcp --transport http --method tools/list
```

The command lists the tools that the server advertises. To call one of them, Wei changes `--method` to `tools/call` and adds the `--tool-name` and `--tool-arg` options, which supply the tool and its argument. He can list and try his permit tools this way, then add the server to Claude as a custom connector.